**Reviewing a teammate's Inference hooks label rule. It handles `found` and allows everything else. What's missing?**

Three more answers and a fallback. Each file frame that Inference hooks file checks (beta, Claude Enterprise) send to your AI security server reports the result of the Microsoft Purview label read in `file.sensitivity_labels.type`. The value is `found`, `unreadable`, `not_applicable` or `not_checked`.

Whether each one leads to allow or deny is your organization's policy, but the rule has to state what happens for `not_checked` and for `unreadable`. A silent catch-all allow hides that decision, and both answers can come from a labeled file. Add a branch for values the rule doesn't recognize, and give them the same treatment as `not_checked`.